The "iPhone experience" is how Ramp CTO Rahul Sengottuvelu described the default that Ramp aims for with its agents, speaking on Office Hours with Boris Cherny. A person opens it, finds a text box, and says what needs to get done, not how to do it. "The prompts must be declarative," he said. His examples of such prompts were "implement this feature," "fix this bug" and "help this person out."